A cancer researcher has dozens of paired read files and dreads typing every path into a spreadsheet by hand. Step 4 of the nextflow-development skill, in Anthropic's Bio-Research plugin from the knowledge-work-plugins repository, builds the samplesheet (the CSV that lists an nf-core pipeline's samples) automatically:

```bash
python scripts/generate_samplesheet.py /path/to/data <pipeline> -o samplesheet.csv
```

The script discovers FASTQ, BAM and CRAM files, pairs R1/R2 reads, infers sample metadata, and validates the result before writing it. For sarek, the variant-calling pipeline she is using, it prompts for tumor/normal status if that status is not auto-detected.

Had she already written a samplesheet, the same script could check it against the chosen pipeline:

```bash
python scripts/generate_samplesheet.py --validate samplesheet.csv <pipeline>
```